Showing a prospect that the advisor listened is the aim of restating their goals and concerns in a proposal, alongside the main planning considerations found during discovery and a picture of what success means to them. That content forms "Understanding Your Needs". It follows "About Our Firm", where the firm's overview, history, assets under management, plain-English investment philosophy, client-relevant team bios and service model appear. Both parts are defined by the investment-proposal skill in Anthropic's GitHub repository anthropics/financial-services.